**`think step by step` and `be thorough` in Claude Code**

In Claude Code, `think step by step` and `be thorough` are not keywords. Claude Code treats them as ordinary prompt text. Wording of this kind can still nudge how hard Claude works inside its current effort setting, but it cannot raise Claude above that setting. The main control for how hard Claude thinks is the effort level, so a user who wants more thinking than the present setting allows should change the effort level instead of adding such phrases.